**Collecting verification values before registering**

Your authorization server gets configured first and registered with Claude Tag afterward, so the first visit to the **Connect an authorization server** form ends in **Cancel**. On that visit, enter the token endpoint in **Token endpoint** and the server's issuer identifier in **Issuer URL**; skip the second field when the server needs the token endpoint URL as its audience. Four rows are then copied out: **Issuer**, **JWKS URL**, **Audience**, and **Subject prefix**. They appear on the card titled **Set your authorization server to accept these values**.